**`workdir`, `client` and `session_id` on `AgentToolContext` (Python)**

`AgentToolContext(workdir=..., client=..., session_id=...)` opens the execution context for a claimed work item in a self-hosted Claude Managed Agents (beta) environment. With the Python SDK, `work` below is the claimed item, and its `work.data.id` supplies the session ID. Because `workdir` is `/workspace`, skills land in `/workspace/skills/<name>/`. Inside the block, `beta_agent_toolset_20260401(env)` returns the standard tools.

```python
from anthropic.lib.tools.agent_toolset import (
    AgentToolContext,
    beta_agent_toolset_20260401,
)

async with AgentToolContext(
    workdir="/workspace", client=client, session_id=work.data.id
) as env:
    tools = beta_agent_toolset_20260401(env)
```